**Scopes for a job that reads both current state and history**

One Claude Enterprise job may list plugins and connectors and then look up the events recorded about them. Those two steps depend on different scopes. The events sit in the Activity Feed, which a key reads with either `read:compliance_activities` or `read:org_audit`. The plugin and connector listings come from the Admin API (connectors in beta, and not for organizations with HIPAA readiness enabled). While the Compliance API is on, a Compliance Access Key reaches those listings with `read:compliance_org_data`.